The status-report skill in Anthropic's Operations plugin offers three tips for writing a status report, and the first is to lead with the headline. Its reasoning concerns how the audience reads. In the skill's words, "Busy leaders read the first 3 lines. Make them count."